# The Two Parts of a `SKILL.md` File

A custom skill for Claude is a folder whose one required file, `SKILL.md`, holds instructions that Claude loads when a task matches the skill. The file has two parts in a fixed order: a block of YAML metadata called frontmatter, and then the instructions.

## Frontmatter

The file must open with the frontmatter, set between lines of three hyphens. It needs two fields, both strings:

```markdown
---
name: brand-guidelines
description: Apply Acme Corp brand guidelines to presentations and documents, including official colors, fonts, and logo usage.
---
```

The `name` identifies the skill. It may contain only lowercase letters, numbers, and hyphens, and it may run to 64 characters. It must also be identical to the name of the skill's directory, so the skill above lives in a folder called `brand-guidelines/`. A value such as `Brand_Guidelines` breaks the rule twice, once with capitals and once with an underscore.

The `description` says what the skill does and when to use it. Claude reads this field to decide when to load the skill. The Agent Skills specification caps it at 1,024 characters.

## Instructions

Everything after the frontmatter is what Claude follows once the skill has loaded. It is ordinary text. Markdown, the lightweight markup found in many note-taking apps, is available for headings, lists, and bold, but an author can write plain paragraphs and skip formatting altogether. Four kinds of content are useful in the body:

- procedures written step by step
- sample inputs with their outputs
- templates or formatting requirements
- edge cases that Claude should handle

In the brand example, the body would list Acme's colors, fonts, and logo rules, along with the kinds of documents that they apply to.